**Q: Surely `block_binding` gets rejected by Claude models that lack preserved thinking? We fall back to one mid-session.**

That isn't the deciding factor. Under the `thinking-binding-controls-2026-08-01` beta header, the Claude API accepts the `block_binding` object wherever the request's `thinking` type allows it. On a model without preserved thinking (the check binding `thinking` blocks to the conversation before them), it is a no-op that still reports model-check drops, meaning blocks the current model cannot read.

You can therefore leave it in place across the switch, provided every model in the route accepts it with the thinking type you send. Watch those types: `enabled` is a 400 on Claude Fable 5.2, Claude Sonnet 5.5's `"between_tools"` rejects `block_binding`, and `"disabled"` with `block_binding` is a 400 on every model.